Pointing Claude Desktop at bootstrap remote configuration involves an on/off switch, an address and a set of OIDC (OpenID Connect) parameters. Each has its own MDM key for plist or registry deployment. The switch is the boolean `bootstrapEnabled`, the address of the bootstrap config is the string `bootstrapUrl`, and the parameters go in the object `bootstrapOidc`. All three arrived together on 2026-06-02, in Claude Desktop v1.10628.0.